FactSet AI-Ready Data, according to its Claude marketplace listing, brings four kinds of FactSet content into Claude: global prices, fundamental analysis, earnings estimates and research insights. The stated aim is to enhance a user's financial analysis, earnings estimates and investment research. The listing describes the data as "trusted, institutional-quality data", which is its own characterization.